After a trade show, a demand generation marketer named Elena holds a list of names with little else attached. She needs fuller records, more companies like the good ones, and a sense of whom to approach first.

With the ZoomInfo plugin from the Claude plugin marketplace, Claude orchestrates ZoomInfo's tools for each of these steps. It can search companies and contacts, and it can enrich either kind of record with firmographics (descriptive facts about a company) and verified contact details. To find lookalikes, the tools use ML (machine learning) similarity matching. Other tools surface buyer intent and real-world business scoops, and AI-ranked contact recommendations are available as well.

Elena doesn't call the tools by name. Signed in with her ZoomInfo account, she describes the outcome, for example "Find companies like Snowflake and rank the best-fit accounts," and Claude selects the skill and tools.